"But we haven't switched that on," says a developer at an agricultural equipment dealer, reading an error about encryption keys. He only wanted to add a parts supplier's domain to Claude's Slack configuration.

The Claude Tag API (beta, Claude Enterprise organizations only) sent status `400` with `cmek_not_ruled_out`:

```text
this API stores no {credential or domain} for an organization that may use customer-managed encryption keys
```

This code covers three situations: the organization uses customer-managed encryption keys (CMEK), it is approved for CMEK, or it has a setup in which Anthropic can't rule CMEK out. Approval alone is enough, so the error can appear without the keys being in use. The refused changes match those of `cmek_operation_unsupported`: adding repositories or plugins, and adding or updating credentials or domain entries. He should ask the company's Anthropic account team what the organization can change.